Per-Space MCP Permissions is one of three features that the Claude marketplace listing for Contentful MCP gives for the Contentful Remote MCP App, which opens Contentful spaces to AI agents. The feature configures which tools are exposed to AI clients, and it does so on an environment-by-environment basis. Its stated aim is scoping access to only what each team or workflow needs.